Someone reading a finished proof wants the observation Y, not the story of the attempt X that led to it. For that reason, the agent that polishes verified proofs in the math-olympiad skill, a plugin in Anthropic's claude-plugins-official repository, should drop the narration from a passage like "First I tried X, which led me to notice Y…" and simply state Y. The skill's presentation guide lists this fault among its anti-patterns and calls it discovery-order exposition.